The `inference_geo` parameter, which selects where Claude's inference runs on the first-party Claude API, does not apply on Amazon Bedrock or on Claude Models on Google Cloud (Google managed). On those two platforms, the endpoint URL or inference profile determines the inference region. Claude Platform on AWS and Claude Models on Google Cloud (Anthropic managed) are different offerings, and both do support `inference_geo`.